**Why some session names appear in color**

When a name in Claude Code's agent view (the `claude agents` screen, currently a research preview) is tinted, the color was picked inside that session. Moving a session to the background with `/background` or with the `←` key does not drop it; the name in the row still shows that color. The command that sets it is `/color`, run within the session whose row you want tinted.